Six pure virtual methods have to be implemented by an authentication listener class in the Zoom Meeting SDK for Windows, according to the partner-built Zoom plugin's `zoom-meeting-sdk-windows` skill. They are `onAuthenticationReturn`, `onLoginReturnWithReason`, `onLogout`, `onZoomIdentityExpired`, `onZoomAuthIdentityExpired` and `onNotificationServiceStatus`. In the skill's example, `onNotificationServiceStatus` is placed inside an `#if defined(WIN32)` block. The interface these six belong to, and from which the example's `AuthServiceEventListener` derives, is `IAuthServiceEvent`:

```cpp
class AuthServiceEventListener : public IAuthServiceEvent {
```